Retyping a command from memory, a contractor for a pet-insurance quoting site reruns the Terraform that built the company's Google Cloud bucket for Anthropic. It stops with "Instance cannot be destroyed." She considers deleting the `prevent_destroy` setting to get past it.

That setting must stay in the file. The bucket serves customer-owned storage in Enterprise Frontier Safeguards (beta) on Claude Platform, and this error has the same remedy as "organization_id differs from the value that Terraform's state keeps": pass the values used in the first apply. For example, if the first apply used these:

```bash
terraform apply \
  -var "project_id=acme-claude-storage" \
  -var "project_number=123456789012" \
  -var "organization_id=8a3f2c1e-5b7d-4e9a-a1c6-2f4e8d0b7c35" \
  -var "bucket_name=acme-claude-retention" \
  -var "region=us-east5"
```

she passes exactly those again. Should the first apply's `organization_id` turn out to be wrong, she changes nothing and contacts the Anthropic account team.